**Separate workspaces do not separate worker access on Google Cloud**

Putting two groups in different workspaces of one project leaves each group's self-hosted worker with access to both workspaces. This holds for Claude Managed Agents (beta) on Claude Models on Google Cloud (Anthropic managed), and the remedy is one project, and therefore one Anthropic organization, per team that needs separate access. The reason is the reach of the role that the worker is granted: all workspaces in a project fall under `roles/claude.user`.